A Claude Opus 4.8 code-review harness often improves when confidence filtering is moved out of the finding step, the stage where the model looks for and reports bugs. A coverage-oriented prompt, one that asks for every issue and says a separate verification step will filter them, can be used even when no second step actually exists. Where the harness does include a separate verification, deduplication, or ranking stage, tell Claude Opus 4.8 explicitly that its job while finding is coverage, not filtering.